**Reading risk detection results in self-hosted Claude Managed Agents**

A team that runs self-hosted Claude Managed Agents can have its agents reviewed by risk detection. The feature is enabled from the console on the team's own server, and its unit of work is the check: a review of the recent sessions of the chosen agents that ends in a report of risks per agent.

Results appear on the **Risk detection** page of the console. A check can take several minutes, and the label **Check running** stays on the page until it finishes. After that, each row stands for one pairing of a risk and an agent. High risk comes first, so the top of the page is where a reviewer begins.

The detail sits two selections deeper. A reviewer selects a risk, then selects a session, and the console shows three things:

- the finding,
- the evidence,
- a recommended fix.

The set of reviewed agents can change after setup. Suppose an administrator unchecked an agent during setup and now wants it covered. On the console, clicking **More actions** (⋯) and then **Select agents** changes which agents are reviewed.

The **More actions** menu also holds the setting for automatic pause. Turning on **Auto-pause** there and confirming allows risk detection to pause agents automatically.